The image setting `"oversized_image": "error"` interacts with server-side fallback, the Claude API beta that retries refused requests on another model.

```json
{"oversized_image": "error"}
```

With a `fallbacks` list, such images are checked up front against every listed model, and the target size given in the error fits all of them. With default routing (`"fallbacks": "default"`), a model that would resize the image is dropped.